Tool input, the arguments of a tool call, comes in fragments when a Claude API response is streamed with `tools:`. A Ruby program that wants to display those fragments as they arrive iterates over a new stream from `client.messages.stream` and reads `partial_json`. In the Ruby SDK, the events to read it from are instances of `Anthropic::Streaming::InputJsonEvent`.

```ruby
stream.each { |event| print(event.partial_json) if event.is_a?(Anthropic::Streaming::InputJsonEvent) }
```

The parsed form of the same input is available from `stream.accumulated_message`.